A call to `httpx2.alias_httpx()` changes what `import httpx` means: afterward, that import resolves to `httpx2` for the whole Python process. The Anthropic Python SDK sends its requests with `httpx2`, an API-compatible fork of `httpx`, so the alias lets tracing and mocking tools that patch `httpx` see those requests. Make the call once at startup, before anything imports `httpx`.

```python
import httpx2

httpx2.alias_httpx()

import httpx  # now resolves to httpx2
```